**Q: Billing and shipping addresses have the same shape in my order schema. Must I paste the definition twice for Claude's structured outputs, or do references work?**

References work. Schemas for structured outputs in the Claude API support `$ref` and `$defs`, as well as `enum`, `const`, `anyOf` and `allOf`. The supported basic types are object, array, string, integer, number, boolean and null.

```json
{
  "type": "object",
  "properties": {
    "billing": {"$ref": "#/$defs/address"},
    "shipping": {"$ref": "#/$defs/address"},
    "status": {"type": "string", "enum": ["open", "shipped"]}
  },
  "required": ["billing", "shipping", "status"],
  "additionalProperties": false,
  "$defs": {
    "address": {
      "type": "object",
      "properties": {"city": {"type": "string"}},
      "required": ["city"],
      "additionalProperties": false
    }
  }
}
```

Don't let a reference loop back on itself, because recursive schemas aren't supported. Every object, including those under `$defs`, needs `additionalProperties: false`.